`overall` is the field in which a per-case LLM auditor, a model call that reviews one case of a Claude eval, gives its verdict: `"ok"`, `"review"` or `"broken"`. It sits beside `case_id` and a `flags` object, as the audit prompt specifies:

```
Return JSON: {"case_id": "...", "flags": {"ambiguous": {"flagged": bool, "reason": "..."}, ...}, "overall": "ok" | "review" | "broken"}
```

Once every case has been audited, cluster the results by flag type. The clusters surface the eval's top issues, each with example case IDs for the report to the user.